The security analysis that the Claude Code Security Reviewer GitHub Action performs on pull requests is also available inside the Claude Code development environment. The anthropics/claude-code-security-review README states that Claude Code includes, by default, a slash command with the same analysis capabilities as the action's workflow. That command is `/security-review`.